Each night, a server at a wind-farm operator resumes a Claude Agent SDK conversation that a partner firm started, and the job dies with a 403 error. The maintainer knows the partner organization's credential is needed but not which kind.

In Claude Code and the Claude Agent SDK, the right credential depends on where the conversation runs. Begin by unsetting any key or token from another organization, because it can override other credentials. Then pick one:

- For a workload, such as this server or a CI job, use the Workload Identity Federation settings of the organization the conversation came from.
- For work on your own machine, sign in to that organization.
- With neither sign-in nor federation settings for it, use one of its Developer API keys.

If the partner's organization can't be accessed by any route, the maintainer has to start a new conversation.